Customer-managed keys on Claude Platform affect feature availability: using one turns some features off or changes them, and structured outputs is among those features with some models. This matters for non-promptable offerings, which need limits enforced by the product and can use structured outputs to make Claude return lookup values such as product IDs. Builders with a customer-managed key should check what it turns off or changes.